Holding a connection open makes little sense for the admin screen of a community theatre's ticketing tool. A volunteer clicks Refresh now and then to see what the seating-plan agent has done so far, and each click is one ordinary PHP request.

Claude Managed Agents lets you poll a session's events as an alternative to streaming them. In the PHP SDK's `$client->beta` namespace, list the events and iterate the result with `pagingEachItem()`:

```php
foreach ($client->beta->sessions->events->list($session->id)->pagingEachItem() as $event) {
    echo "{$event->type}: {$event->id}\n";
}
```

Every event exposes `$event->type`, such as `agent.message` or `session.status_idle`, and `$event->id`, which identifies it. The call uses the SDK's default HTTP client, since the streaming Guzzle transporter is needed only for `streamStream()`. Running the loop again on the next click shows the volunteer the session's events as of that moment.